**I assumed Claude visits the link itself in the Cookbook's web page summary example. Isn't that how it works?**

Not in that recipe. In the Claude Cookbook recipe for summarizing web pages with Claude Haiku, your application downloads the page using the Python `requests` library, and only afterwards involves the Claude API:

```python
import requests

url = "https://en.wikipedia.org/wiki/96th_Academy_Awards"
headers = {
    "User-Agent": "claude-cookbook-example/1.0 (https://github.com/anthropics/claude-cookbooks)"
}
response = requests.get(url, headers=headers, timeout=30)

if response.status_code == 200:
    page_content = response.text
else:
    print(f"Failed to fetch the web page. Status code: {response.status_code}")
    exit(1)
```

`page_content` is assigned only when the status code is 200. Any other status gets printed and the script stops with `exit(1)`, so a failed fetch never reaches the prompt. The custom `User-Agent` matters because Wikimedia refuses the default python-requests one with a 403.